**What Claude Code declines to pick up from a project**

Opening a folder in Claude Code does not mean that everything configured in it takes effect. Some content waits until the workspace or repository has been trusted, and Claude Code reports what it skipped.

Permission entries are the first case. A workspace can list entries under `permissions.allow`, and Claude Code disregards them while the workspace is untrusted. The warning gives the count and the origin: `Ignoring N permissions.allow entries from ... this workspace has not been trusted`.

Skills, commands and agents are the second case. When they come from a repository that has not yet been trusted, they stay unloaded, and the message reads `Skills, commands and agents from ... were not loaded: that repository isn't trusted yet`. A developer who can't find a team's command after cloning should check for this line before assuming that the command is broken.

Two other refusals have different causes. Claude Code ignores certain variables that are set in `env`, and the related message is `set your own sign-in in your shell or ~/.claude/settings.json`. It names the two places where a sign-in belongs: the shell, or that file in the home directory. Location can also be the obstacle. A network path is rejected as a working directory, with the text `is a network path, which cannot be added as a working directory`.

All four messages apply to the CLI, the Desktop app and cloud sessions alike.